**Review comments on a proposal: "Poll for tickets and route them with Claude"**

*Proposal summary.* The author wants to connect a ticket routing script, which classifies support tickets by intent through the Claude API, using a pull-based design. The code would fetch the newest tickets from the support ticket system on a schedule and route each batch when it is fetched.

**Comment 1, on effort: agreed.** Pull-based integration is the easier of the two patterns to implement, which is a fair reason to favor it.

**Comment 2, on the schedule: please justify the interval.** The proposal names no pull frequency, and this setting can go wrong in both directions. Pulling too often might send unnecessary calls to the support ticket system. Pulling too rarely might make routing overly slow, since tickets are routed only at pull time.

**Comment 3, on the alternative: add a comparison.** A push-based design, in which the ticket system sends webhook events to our code, is more web-scalable than polling. Its cost is that we would have to expose a public endpoint. The proposal should say why we accept less scalability in return for simpler implementation.

**Comment 4, on feasibility: check this first.** The choice between push and pull depends on which APIs our support ticketing system provides. Please list them. We need to know whether it can send webhook events and whether it lets us fetch the latest tickets.

**Comment 5, on packaging: required change.** The plan treats the script as the finished deliverable. It needs to be wrapped in a service, and that requirement would stand if we switched to push, so please add it to the estimate now.